**Cowork on my Debian desktop says virtualization isn't available. Does that mean my hardware is too old and I need a new PC?**

Probably not. Most computers support the hardware virtualization, called KVM, that Claude Cowork uses in Claude Desktop on Linux (beta), but it is sometimes turned off in firmware. When Cowork reports that virtualization isn't available, open your BIOS or UEFI settings, enable virtualization there, and restart the computer. Two further requirements apply as well: your user must belong to the KVM group, and QEMU with its supporting packages must be installed. Virtualization is only needed for Claude to run commands on your computer. With unified Claude, tasks run in the cloud, so it isn't mandatory for those.